Repeating a check on a schedule inside a Claude Code session became possible on March 7, 2026. Version 2.1.71 supplied cron scheduling tools for in-session recurring prompts, plus a command for repeating a prompt or slash command at an interval, as in `/loop 5m check the deploy`. Halting scheduled cron jobs at once, in the middle of a session, followed on March 10, 2026, when version 2.1.72 introduced the environment variable `CLAUDE_CODE_DISABLE_CRON`.